**Handling tool approval requests in your own code**

An application built on the Claude Agent SDK may need its own logic to respond when the agent's tool calls require approval. The SDK supports this by accepting a callback that you write and place in the session's options object. In Python that callback goes in the `can_use_tool` field of `ClaudeAgentOptions`. In TypeScript it goes in the `canUseTool` field of `Options`.